**Getting the last version of a document an agent revised**

After several revisions, an agent's file may be the result of one full write followed by smaller patches. You can recover the final text in Python by starting from an empty string, `content = ""`, and walking the session's events for that file in sequence: replace everything when the agent wrote the file, and substitute a single occurrence when it edited. In the Claude Managed Agents beta these steps are logged as `agent.tool_use` events, each bound to `ev` here:

```python
if ev.name == "write":
    content = ev.input["content"]
elif ev.name == "edit":
    content = content.replace(ev.input["old_string"], ev.input["new_string"], 1)
```